**Claude Code: OAuth and sign-in URL messages classed as authentication errors**

`Issuer mismatch in authorization response (RFC 9207)` is listed as an authentication error in the Claude Code error reference. Three more messages share that classification: `Stopped an OAuth request`, `Refusing to send credentials to non-https token endpoint`, and `This server's URL is missing or not a valid URL, so sign-in can't start`. A Claude Code user who sees any of the four should look under authentication for its explanation.